**Q: I'm the admin who'll own our Claude Desktop rollout on a third-party provider. What controls do I actually get?**

Claude Desktop on third-party (3P) gives administrators a long list of controls. For setup, there are the admin console, endpoint or gateway configuration, feature toggles and auto-updates. For extensions, you can distribute skills, hooks and plugins, use skill scanning, and keep an MCP server allowlist. Features that shape what users see include a status line, an organization announcement, ready-made projects and incognito chats. For access and consumption, you have per-user usage caps, user management via UI, and RBAC (role-based access control). Data retention policies are available as well. User management via UI and RBAC come through the Enterprise Admin Console; MDM or bootstrap-server deployments manage access through those channels.